The inventory vendor that Kwame's shop uses gave him two values, a key and a secret, and told him each must travel under its own label. He is wiring the vendor's MCP (Model Context Protocol) server into a Claude Code plugin.

The authentication reference in the plugin-dev toolkit's mcp-integration skill describes API keys as an alternative to Bearer tokens, often sent in custom headers. Both values go in the server entry's `headers` object, filled from environment variables (the URL is a placeholder):

```json
{
  "api": {
    "type": "http",
    "url": "https://api.example.com/mcp",
    "headers": {
      "X-API-Key": "${API_KEY}",
      "X-API-Secret": "${API_SECRET}"
    }
  }
}
```

Services may also use authentication headers of their own. The reference shows `"X-Auth-Token": "${AUTH_TOKEN}"`, `"X-User-ID": "${USER_ID}"` and `"X-Tenant-ID": "${TENANT_ID}"` on an `sse` server, filled in the same way. Kwame uses whichever header names his vendor expects.